**I'm not a programmer, and I figured `sim_report.md` from the Clinical Trial Forecast skill would open with code I can't follow. Does it?**

It should not. In Anthropic's Clinical Trial Forecast skill, which returns a probability of success for a registered clinical trial along with a cited report, `sim_report.md` is the simulation chapter of that report. The simulation brief fixes its order as "plain language first, numbers second, code last". A reader therefore meets the explanation in ordinary words at the start, finds the numerical results after that, and reaches the code at the end of the chapter.